**Q: Surely Anthropic only penalizes the person who typed the bad prompt? My SaaS product has lots of users on the Claude API, and I can't picture all of them being affected by one.**

They can all be affected. Anthropic ties each Claude API request to the organization that makes it, so your users' requests count as your organization's traffic. Without user profiles, one end customer's usage can lead to a restriction or a ban on your whole organization. User profiles address that shared risk. Once each end customer has a profile, and its ID goes on every request you make for that customer, Anthropic can separate their traffic. A restriction or ban can then apply to that one user profile instead of your entire organization.